**A spreadsheet hit our Inference hooks server last week with a Purview label. The same person uploaded it again today and the label is gone. Can that really happen?**

Yes. The `sensitivity_labels` object in a file frame, the request your AI security server gets for a checked upload, reports what the file says about itself. A Microsoft Purview Information Protection (MIP) label is only text stored in the file. Anyone able to edit the spreadsheet can change the label or remove it before uploading again.

Your policy should allow for both cases, since a missing label may have been stripped and a present one may have been altered. Inference hooks are limited to Claude Enterprise organizations, and file checks are in beta.